**Five testers were assigned, two show up**

A coffee-roasting chain assigned a "Screening trial" role to five people, but its prompt-checking server logs traffic from just two. The missing three are an owner and two regular users.

This follows from how Inference hooks (Claude Enterprise only) behave with **Inspect** set to **Only selected roles**. Requests go to the AI security server only for members who meet both conditions: set to **Custom roles**, and assigned a selected role. A member set to **User**, **Owner** or **Primary owner** isn't inspected, even while holding the selected role. If nobody meets both conditions, nobody is inspected at all.

Broad roles get no special treatment. A custom role whose **Capability access** is **All capabilities** or **All generally available** counts only when you select it. To grow the trial, use members set to **Custom roles** and select each role you want covered.